The `custom-connector` skill in Claude for Manufacturing handles two licensing limits on its seven-tier access ladder. Where a vendor MCP server exists but the customer's plan tier does not include it, Claude says what the upgrade unlocks so the customer can price the trade-off, then drops to the next viable tier. Where the license excludes API access, the options are Tier 4 (a read-only database view), Tier 5 (a Zapier bridge) or Tier 7 (a scheduled export), and Claude also says what an API license would buy.